**Q: Am I right that in a growth-pulse report from Anthropic's Small Business plugin, the bad-news bullets have to explain why something went wrong, not only report it?**

Yes. The growth-pulse skill's output template asks that every item under "What isn't" be specific and include both the number and the likely cause. Items under "What's working" must also be specific and include the number, but the template does not require a cause for them:

```
### What's working

- <Specific, with the number>

### What isn't

- <Specific, with the number and the likely cause>
```

One "What isn't" bullet in the template's made-up example gives a median first response of 31 hours and attributes it to paid-social leads arriving at all hours and sitting overnight.